**Q: Go MCP server on STDIO. What should I log with?**

A: Use `log.Println()` from Go's `log` package, which defaults to stderr. A logging library is also fine for a STDIO-based Model Context Protocol (MCP) server, provided it writes to stderr or to files. The thing to avoid is standard output, since writing there corrupts the JSON-RPC messages and breaks the server. In practice the change is often one word:

```go
// Instead of this, which writes to stdout:
fmt.Println("Processing request")

// write this, which defaults to stderr:
log.Println("Processing request")
```

The same swap applies to `fmt.Printf()`, which also writes to stdout and must never appear in a STDIO-based Go MCP server.